Two options sit on a platform director's desk: add capacity to a struggling system once more, or rebuild it. Sachin Malhotra faced that choice with Anthropic's test impact analysis service, which decides which tests run on each change, and wrote about it on September 14, 2026. His lesson is to "always plan for the exponential." He argued that the common techniques (buying bigger machines, parallelizing processes, restarting the service) each bought a fraction of the time they did a year earlier. A complete redesign, meanwhile, also takes a fraction of the time and is much more sustainable now that writing code is no longer the bottleneck. He anticipates that horizontally scaled test selection architecture, spread across many workers, will become industry standard as teams running agents create both more pull requests and more tests.